A grant-research agent for nonprofits passes along anything the fundraiser types mid-task by adding it to the message that returns tool results. In one turn, Claude calls the app's own database tool and also a server tool that hasn't produced its result. The fundraiser has just typed "skip federal programs."

Usually such text goes in a block after the last `tool_result`. The Claude API has two cases where it can't, because the user message with the results must contain `tool_result` blocks and nothing else:

- The turn also called a server tool that has no result yet.
- The turn used programmatic tool calling.

This turn is the first case. The agent sends the database result alone, holds on to the fundraiser's sentence, and adds it to the next user message. The relay code should test for both conditions before attaching any text.